`report-generation-prompt.md` and `sample-report-output.md` are two companion files in the GitHub repository anthropics/claude-code-monitoring-guide. The first holds the complete prompt for generating a Claude Code productivity report, with all metrics and detailed instructions. The second holds a complete sample generated report, including all of its visualizations and metrics. The main guide, `claude_code_roi_full.md`, links to both.